**How does the Claude Managed Agents PR review notebook show that a bug is real? Also, we use the Agent SDK, so is there an equivalent for that, or a complete app?**

In `CMA_review_pull_requests.ipynb`, each bug is proved through a custom tool, and it is your own code that answers that tool with a clean test run. The notebook is the Claude Managed Agents cookbook that finds, proves and fixes bugs in a pull request. For the Agent SDK, the matching version is `pr_review_crew.ipynb`. The full app lives in a different repository, anthropics/claude-quickstarts, in the `pr-review-crew` folder at https://github.com/anthropics/claude-quickstarts/tree/main/pr-review-crew.